Some questions typed into a chemistry homework helper get declined by Claude. To find out why, the developer has been scanning reply text for phrases like "I can't help" and guessing at the cause, which produces a messy and unreliable report.

The Messages API marks these cases in structured fields. A refusal response has `stop_reason: "refusal"`, so the code can test that value instead of matching phrases. A refusal response also includes a `stop_details` object, which identifies the policy category that triggered the refusal. This holds on every model, so the same check keeps working if the app moves from `claude-opus-5-6` to another model.

The developer replaces the phrase scanner with two steps: read `stop_reason` on each response, and when it equals `"refusal"`, record `stop_details`. The weekly report can then group declined questions by policy category.